**Showing what a hook is doing, and capping its run time**

Priya maintains a web app and has Claude Code run a lint script after every file edit. While the script runs, her teammates can't tell what is happening, and now and then it hangs.

Her script is a hook handler, the action Claude Code runs automatically when an event matches. All handlers share a set of common fields. `type` is required and is one of `"command"`, `"http"`, `"mcp_tool"`, `"prompt"`, or `"agent"`. The optional ones are `if` (a filter), `timeout` (seconds before canceling), `statusMessage` (a custom spinner message displayed while the hook runs), and `once`, which is honored only in skill frontmatter. Priya needs `timeout` and `statusMessage`:

```json
{
  "type": "command",
  "command": "/path/to/lint-check.sh",
  "timeout": 30,
  "statusMessage": "Linting edited files"
}
```

The same two fields would work on an HTTP, MCP tool, prompt, or agent handler.